# Code review: saving agent output from a Managed Agents session (Go)

A developer submitted this loop body, which stores the files of a Claude Managed Agents (beta) session using the Anthropic Go SDK. The listing runs once, as soon as the session goes idle, and `f` is the current entry.

```go
resp, err := client.Files.Download(ctx, f.ID, anthropic.FileDownloadParams{})
if err != nil {
    panic(err)
}
data, _ := io.ReadAll(resp.Body)
os.WriteFile(f.Filename, data, 0o644)
```

**Keep the download call.** Listing goes through `client.Beta.Files`, yet downloading goes through `client.Files`, with `f.ID` and an empty `anthropic.FileDownloadParams{}`. That line is right. It still needs a `f.Downloadable` check in front, because other files produce a 400.

**Close the body.** After `io.ReadAll(resp.Body)`, call `resp.Body.Close()` and inspect the read error.

**Change the path.** `f.Filename` comes from the agent or from whoever uploaded the file, not from this program. Name the local copy by `f.ID`, inside a directory for the session.

**Allow for delay.** A single listing at the moment of idleness can miss output files, which may take a few seconds to appear. Repeat the listing if an expected file is absent.

The revised version creates the directory before the loop:

```go
outDir := filepath.Join("session_files", session.ID)
if err := os.MkdirAll(outDir, 0o755); err != nil {
    panic(err)
}

// inside the loop
if !f.Downloadable {
    continue
}
resp, err := client.Files.Download(ctx, f.ID, anthropic.FileDownloadParams{})
if err != nil {
    panic(err)
}
data, err := io.ReadAll(resp.Body)
resp.Body.Close()
if err != nil {
    panic(err)
}
if err := os.WriteFile(filepath.Join(outDir, f.ID), data, 0o644); err != nil {
    panic(err)
}
```